**My `await foreach` over a Claude Managed Agents stream finished. Does that mean the turn is complete?**

*No exception, the C# loop simply ran out of events. I've been treating that as success.*

Running out of events proves nothing, because the event stream of this beta API can end before the agent's turn does. Keep a `done` flag that becomes true only on a terminated event or on a final idle event, meaning one whose stop reason isn't requires-action. If enumeration ends with the flag still false, you need to reconnect, and throwing an `IOException` is one way to signal it.

```csharp
using var stream = await client.Beta.Sessions.Events.WithRawResponse.StreamStreaming(session.ID);
// Send the user message here.
bool done = false;
await foreach (var e in stream.Enumerate())
{
    if (e.Value is BetaManagedAgentsSessionStatusTerminatedEvent) done = true;
    else if (e.Value is BetaManagedAgentsSessionStatusIdleEvent idle)
        done = idle.StopReason.Value is not BetaManagedAgentsSessionRequiresAction;
    if (done) break;
}
if (!done) throw new IOException("The stream ended before the turn did; reconnect.");
```

On reconnecting, open a new stream and don't resend the user message.